At quarter's end, a finance analyst named Ruth is trying to explain why her company's Claude seat count differs from the one in her forecast. Anthropic's Compliance API gives her a log of plan and seat events through `GET /v1/compliance/activities`, filtered with `activity_types[]`:

- `subscription_started`: a new Team or Enterprise subscription was created.
- `subscription_upgraded`: the plan was upgraded, for example from Team to Enterprise.
- `subscription_renewed`: the subscription was renewed.
- `subscription_cancellation_scheduled`: cancellation was scheduled at the end of the billing period.
- `subscription_resumed`: a scheduled cancellation was reversed.
- `subscription_quantity_updated`: the contracted seat quantity was updated.
- `seat_tiers_purchased`: seat tiers were purchased or upgraded on a subscription.
- `seat_tier_changes_cancelled`: scheduled seat tier downgrades were cancelled.

Ruth's forecast assumed a downgrade, so she begins with `seat_tier_changes_cancelled` and `subscription_quantity_updated`.